An IT technician at a logistics firm has to add a connector to a plugin and finds several JSON files in its folder. He needs to know which one holds the server settings.

According to the cowork-plugin-customizer skill in Anthropic's anthropics/knowledge-work-plugins repository, the first place to look is `plugin.json`. If it has an `mcpServers` field, that field gives the path of the MCP config file, where MCP servers (connectors) are listed:

```json
{
  "name": "my-plugin",
  "mcpServers": "./config/servers.json"
}
```

Here the file to edit is `./config/servers.json`. If `plugin.json` has no `mcpServers` field, the default is `.mcp.json` at the plugin root. The skill adds one further case: when `mcpServers` points only to `.mcpb` bundled servers, a new `.mcp.json` is created at the plugin root.